An empty result from a filtered search against a Glean-compatible backend may come from a naming mismatch. Such a backend may label an app differently from real Glean, and it may have extra internal datasource names of its own covering wikis, ticketing or people directories. The remedy given by Anthropic's enterprise-search skill (claude-tag-plugins repository) is to run the query again after removing the datasource filter, the option that narrows results to a named app.